Some rows in Kwame's release report print the word "undefined" where a branch name or label should appear. He is a build engineer, and the report lists earlier agent conversations with their folders and start dates.

The data comes from `SDKSessionInfo`, the session metadata type in the TypeScript Agent SDK, and several of its fields are allowed to be `undefined`. They include `firstPrompt`, the first meaningful user prompt; `gitBranch`, the git branch at the end of the session; `cwd`, the working directory; `tag`, a user-set tag (see `tagSession()`); and `createdAt`, the creation time in milliseconds since epoch, taken from the first entry's timestamp.

Kwame adds fallbacks for the values that can be missing:

```typescript
import { listSessions } from "@anthropic-ai/claude-agent-sdk";

for (const s of await listSessions()) {
  console.log(s.cwd ?? "-", s.gitBranch ?? "-", s.tag ?? "-");
}
```

His branch column reflects where each session ended.